Ingrid is planning three months of work to automate how her engineering company gives Claude its tools in Slack: adding access keys, allowing websites and connecting them to channels. Her company's Claude organization stores its data outside the US, and she wants to know what can be automated before she assigns developers.

The Claude Tag API is the product for this job. It is in beta for organizations on a Claude Enterprise plan, and it creates bundles, adds credentials and domain entries to them, and attaches them to Slack channels. However, some organizations can't make all of these changes through it. Organizations that store their data outside the US are one example, and those that use customer-managed encryption keys are another.

Ingrid should ask her company's Anthropic account team what her organization can change, then plan the automation around that answer.